To make two teams that use the same Claude model bill separately on Amazon Bedrock, Claude apps gateway needs a distinct id per team, each routed to that team's tagged application inference profile. Both ids below contain `claude-opus-4-8`, the id of the model being served, which lets the gateway's spend meter price their requests. The mappings go under `models` in `gateway.yaml`:

```yaml
models:
  - id: platform-claude-opus-4-8
    upstream_model:
      bedrock: arn:aws:bedrock:us-east-1:123456789012:application-inference-profile/abc123
  - id: data-claude-opus-4-8
    upstream_model:
      bedrock: arn:aws:bedrock:us-east-1:123456789012:application-inference-profile/def456
```